**`~/.claude/agents/` and `.claude/agents/` in Claude Code**

`~/.claude/agents/` and `.claude/agents/` hold filesystem-based subagents, which are agents defined as markdown files. Claude Code watches both directories and picks up a new or edited file within a few seconds, without a restart. Three situations still call for restarting the session: it was started with `--disable-slash-commands`, the file sits under an added directory (for example one added with `--add-dir`), or the `agents` directory was created mid-session on a version before Claude Code v2.1.329.